A second Google Cloud project might start calling Claude and need the same Anthropic programs as the first one. The same need arises with an additional AWS account or Azure subscription, and also the first time an organization wants a program to apply to its Claude usage on AWS, Google Cloud, or Microsoft Azure. Sending user profile IDs from Claude Models on Google Cloud (Google managed) or Amazon Bedrock is a further case. Each of these calls for a linked cloud account, meaning a cloud account that the organization has proved to Anthropic that it administers.